A veterinary clinic network has a "clean slate" script for Claude's setup in Slack. It strips out every repository and plugin, then rebuilds the lists from a template, on the assumption that the second half always succeeds.

The setup is a Claude Tag Bundle, whose contents are instructions, repositories, plugins, credentials, and domain entries, and the script uses the Claude Tag API (beta, Claude Enterprise organizations only). Some Claude organizations have restricted changes: they can't add repositories, plugins, credentials, or domain entries to a Bundle. For several of them, such as one that stores its data outside the US, a request that only removes is allowed while an add is refused. The strip step could succeed and the rebuild fail, leaving no way to put the items back through the API.

Before running the removal, the developer should ask the Anthropic account team what the organization can change.